**`network_mode` on the `cloudflared` service**

`network_mode` set to `"service:mcp-proxy"` makes cloudflared share the network namespace of the proxy container in the Docker Compose stack for MCP tunnels on Claude Platform (research preview). As a result, `localhost:8080` inside the cloudflared container reaches the proxy's listener. Both install paths, with and without programmatic access, put the setting on `cloudflared`:

```yaml
cloudflared:
  command: tunnel --no-autoupdate run --url http://localhost:8080
  network_mode: "service:mcp-proxy"
```